**Decision guide: which Zoom Video Management path holds the videos or playlists you want**

The Zoom Video Management API exposes videos at three paths and a channel's playlists at a fourth. According to the endpoint inventory in the partner-built Zoom plugin for Claude, published in Anthropic's knowledge-work-plugins repository, the base URL is `https://api.zoom.us/v2`. Pick the path by the set of items in question.

**All videos.** Send GET to `/video_management/videos`. Its operation ID is `ListAllVideos`, and it is the only operation the inventory shows on that path. Joined to the base URL, the request is:

```
GET https://api.zoom.us/v2/video_management/videos
```

**The videos of one channel.** Use `/video_management/channels/{channelId}/videos`. GET lists them as `ListChannelVideos`, POST adds them as `AddChannelVideos`, and DELETE deletes them as `DeleteChannelVideos`.

**The videos of one playlist.** Use `/video_management/playlists/{playlistId}/videos`. The operation IDs are `ListPlaylistVideos` for GET, `AddPlaylistVideos` for POST and `DeletePlaylistVideos` for DELETE.

**The playlists of one channel.** Use `/video_management/channels/{channelId}/playlists`. Listing is GET (`ListChannelPlaylists`), adding is POST (`AddChannelPlaylists`) and deleting is DELETE (`DeleteChannelPlaylists`).

The three nested paths follow one pattern: each takes GET, POST and DELETE, and none has a PATCH operation in the inventory. An integration that only reads can start from any of the four GET operations, but adding or deleting requires a `channelId` or a `playlistId` in the path.

The canonical OpenAPI JSON that the inventory mirrors is at https://developers.zoom.us/api-hub/video-management/methods/endpoints.json.